A freight-logistics product summarizes shipment exceptions for carriers using Claude Opus 5.6 on Amazon Bedrock. Its engineers configured retention once, in `us-east-1`, and are now expanding to a second AWS Region. They assume the earlier setup carries over because it was described as an account setting.

The setting is made per Region. The company is a platform for Enterprise Frontier Safeguards (EFS), which keeps retained prompts and responses in customer-controlled storage, but these carriers don't use EFS. To serve non-EFS end customers Claude Opus 5.6 or Claude Fable models, a platform sets the account retention mode to `aws_review` in each Region that it uses.

The original command was:

```bash
aws bedrock put-account-data-retention --mode aws_review --region us-east-1
```

The team repeats it with the new Region's name as the `--region` value, and adds the step to its expansion checklist for any later Region.